**I expected to find Claude Desktop's bootstrap URL option in the Admin Console like most other settings. Am I missing it?**

You aren't missing it. In Claude Desktop on 3P, a bootstrap server is one of the places that can return managed configuration to the app, and its keys make up the Source category. None of those keys carries the Admin Console badge, the marker showing that a key also works with that kind of deployment.

The six keys and their names in the app are:

- `bootstrapEnabled`: Use bootstrap config
- `bootstrapUrl`: Bootstrap config URL
- `bootstrapOidc`: Bootstrap OIDC parameters
- `bootstrapHeaders`: Bootstrap request headers
- `bootstrapHeadersHelper`: Bootstrap headers helper script
- `trustBootstrapDelivery`: Trust bootstrap-delivered settings

The one you were looking for is `bootstrapUrl`.